One tool is all that Claude is offered for generating an application design with Pega Blueprint, the AI-powered application design product listed in the Claude marketplace. A user describes the application they want, and Claude makes a single tool call to produce the design. On the Pega Blueprint connector's listing, the only entry under Tools is `Create_Blueprint`.